**Q: I'm new to connectors. What stops Claude in Excel from running an MCP tool I didn't want it to run?**

Your approval is the only check. The Claude for Microsoft 365 add-in uses only MCP servers that have no tool rule, which is an admin setting such as "allow" or "blocked" for a tool. Without a rule, the add-in asks you before each tool call. It stops asking if you select the "Always allow" button for that server, such as "Always allow FactSet tools". That choice covers all of the server's tools, including ones other than the tool you were just asked about. No Enterprise Admin Console setting removes that button from the approval card.